# Config review: a `~/.ssh/config` used by Claude Desktop

Alice reaches `devbox` through a jump host, an intermediate machine between her computer and the remote one. Claude Desktop showed her `Change how you reach <host>’s jump host`. This is the file on her computer:

```text
Host *
  ConnectTimeout 30

Host devbox
  HostName devbox.internal.example.com
  User alice
  ProxyCommand /usr/bin/ssh -W %h:%p bastion.example.com
  ConnectTimeout 60
```

**Comment 1: the `ProxyCommand` line.** That message calls for replacing or rewriting this line. The replacement is `ProxyJump bastion.example.com`. To keep `ProxyCommand`, write it as `ssh -W %h:%p bastion.example.com`, with plain `ssh` in place of the absolute path. Any other option, such as `-i` or `-o`, would move into the jump host's own `Host` entry.

**Comment 2: the timeout value.** Sixty seconds is too short. A connection through a jump host or a `ProxyCommand` needs a `ConnectTimeout` above 90 seconds, plus any time that the jump host spends waiting for you, such as for a phone approval. A machine that takes more than 30 seconds to respond needs a value above its response time, because Desktop's default `ssh` timeout is 30 seconds.

**Comment 3: the order.** `ssh` uses the first value that it finds for a host, so the `Host *` entry's 30 wins here. The `devbox` entry must sit above any `Host *` entry that sets `ConnectTimeout`.

Revised entry, placed above `Host *`:

```text
Host devbox
  HostName devbox.internal.example.com
  User alice
  ProxyJump bastion.example.com
  ConnectTimeout 120
```

**Comment 4: naming and restart.** Had the **SSH host** field held `user@hostname`, the entry would be named `Host hostname`. After saving, quit and reopen Desktop.